A portfolio operations analyst has board packs scattered around: some on a shared drive, some in a folder on his laptop, a few as email attachments. He isn't sure he must gather them in one place before asking Claude which companies could benefit from AI.

Under the `ai-readiness` skill, part of the private-equity plugin in Anthropic's anthropics/financial-services repository, Claude's first move is to ask where the portfolio materials live instead of assuming. It offers three options. One is MCP servers, meaning connections to a data room, SharePoint, Google Drive, or a portfolio-ops database if one is connected. Another is local files, given as a folder path on disk holding quarterly decks, financials and board packs. The third is file uploads: dragging PDFs, PowerPoint or Excel files into the conversation. He answers with whichever applies.